**What can lie behind `thread_not_found`**

`thread_not_found` comes back as a 404 when the Claude Messages API cannot continue a message thread (beta), and the error does not state a cause. Possible causes include these:

- The thread expired.
- The API did not store the previous turn, for instance because a fallback model wrote it or because it ended in a tool call cut off by `max_tokens`.
- The new messages add something that the stored conversation cannot take, such as the first image in a conversation that had none.